**`expires_at` in the Claude API's FileMetadata**

`expires_at` is an optional field of the FileMetadata object returned by the Claude API's List Files endpoint, `GET /v1/files`. It is either a string or null. As a string, it is an RFC 3339 datetime, such as `2025-05-15T18:37:24.100435Z`, marking when the file will expire and become unavailable for download. Null means the file does not expire. For a file uploaded with `expires_in_seconds`, `expires_at` equals the upload time plus that value.